Dele runs operations for a small consultancy and was about to ask a contractor to write a scheduled job that renews the company's Zoom credentials and deletes stale ones. The contractor pointed out that the Server-to-Server OAuth with Redis pattern, from the partner-built Zoom plugin in anthropics/knowledge-work-plugins, needs no manual refresh logic.

The token is cached in Redis with a TTL, a time limit after which Redis removes the key. Redis's TTL-based expiration therefore handles cleanup of the old token. Once the key is gone, the next request to a protected route passes through the `tokenCheck` middleware, which finds nothing cached, requests a new token from Zoom and caches it again. That is how the token auto-refreshes when its Redis TTL expires, so Dele's scheduled job has nothing left to do.